**Q: Is there a browser in Claude Code cloud sessions? My test tooling needs a path to a Chrome binary.**

Yes. A Claude Code cloud session comes with Chrome for Testing pre-installed at `/usr/bin/google-chrome`. The `CHROME_PATH` environment variable is already set to that same path, so a script can read the variable instead of hardcoding the location. To confirm it, ask Claude to run this command on the session's VM:

```bash
echo $CHROME_PATH
```

The output is `/usr/bin/google-chrome`. You don't need to install Chrome in a setup script for this. The pre-installed Node.js tooling in cloud sessions also includes chromedriver.